A developer who runs scripts against the Claude API on their own laptop or desktop, and who still authenticates with a legacy workspace key, does not need to create another key to move off it. For code on your own computer, Claude Platform recommends signing in with the CLI, a method called CLI sign-in. The workspace key being replaced is the legacy Developer API key type that has no owner and continues working after the people who set it up are gone.